# Design note: monitoring and gates for MCP tunnel CA replacement

**Scope.** This note sets the checkpoints for a Claude Enterprise MCP tunnel on Docker Compose whose certificate authority (CA) was created by the setup component.

**The CA date is ours to track.** The tunnel stack has a daily renewal for the proxy's server certificate, but it doesn't renew the CA. Requests fail when the CA expires, so the replacement must be complete before that date. An install with a supplied CA and key has a tighter deadline, more than 90 days before expiry, and uses a different procedure.

**Gate 1: setup must pass.** After the stored CA is deleted, setup runs from the deployment directory with the setup token exported as `API_TOKEN`:

```bash
(
  printf 'Setup token: '; read -rs API_TOKEN; echo
  export API_TOKEN
  docker compose run --rm -T -e API_TOKEN setup </dev/null
)
```

A passing run puts its CA and the proxy's server certificate in `data/` and ends its log with `init completed successfully`.

Working traffic is no evidence for this gate. After a failed setup, the proxy goes on serving the certificate that it already has until that certificate expires, and the daily renewal raises the problem only 30 days before that date. A failed run must be corrected and repeated before the operator moves on.

**Gate 2: the signature check.** The stored CA must have signed the stored server certificate:

```bash
sudo openssl verify -no-CApath -no-CAstore -CAfile data/ca.crt data/tls.crt
```

Only `OK` opens the gate. With any other result nothing is revoked, because revoking a CA makes requests fail immediately on each install still using it.